**Q: We granted `Files.ReadWrite.All`, so Claude should be able to edit SharePoint list items too, right?**

List items are covered by a different scope. In the local Microsoft 365 connector for Claude Desktop, `Sites.ReadWrite.All` is what lets Claude create, update, and delete items in SharePoint lists. `Files.ReadWrite.All` applies to files and folders that the user can edit in OneDrive and SharePoint: Claude can create, update, rename, move, copy, and delete them, and make a sharing link for a file. Paired with `Sites.Read.All`, it also lets Claude publish an HTML page on a SharePoint site and change that page later. For list edits, add `Sites.ReadWrite.All` to the entry's `scope` field and consent it on the app registration.